The Activity Feed in Anthropic's Compliance API delivers records on an at-least-once basis. A traversal that follows pagination correctly will return every activity one or more times, so nothing is skipped. The guarantee does not promise exactly one copy: when a run fails partway and the client retries, activities that were already written to storage can arrive again. Clients handle this by deduplicating on the `id` field of each `Activity` object.